The program known as a workflow receives the results of its agents in Claude Managed Agents (beta). During a workflow run, which is one execution of that agent-written program, an agent's result goes to the program and not to the agent that the session runs. The program therefore takes the next step by itself. It determines which agents run next, and it writes the prompts they work on.